Lesson plans in a tutoring service are produced by Claude and handed to a `save_lesson` tool. The team assigns cheap jobs to `claude-haiku-4-5-20251001` and harder ones to `claude-opus-5-6`, and both routes show a blank preview until a whole parameter is finished. The engineer worries that any fix will need a per-model allowlist.

Fine-grained tool streaming needs no such list, because every model supports it. The feature sends a tool's input to the client while Claude is still generating it, and the server neither buffers nor validates the JSON first. The engineer sets `eager_input_streaming` to `true` on the user-defined tool and enables streaming on the request, and the same tool definition serves both routes.

```json
{
  "name": "save_lesson",
  "description": "Save a lesson plan",
  "eager_input_streaming": true,
  "input_schema": {
    "type": "object",
    "properties": {"plan": {"type": "string"}},
    "required": ["plan"]
  }
}
```

Unvalidated input can be partial or invalid JSON, so the client accumulates the fragments and guards the parse.